**I work in fundraising, and whenever I paste something into Claude I get an answer that's fine but bland, so I end up writing it myself. I assume I'm just bad at this. Am I?**

Anthropic says otherwise. Its page for the webinar "Claude for Nonprofits: A Staff Guide to Making Claude Useful on Day One" claims that most nonprofit staff on Claude follow that pattern: they open a chat, paste something in, get "a decent but generic answer," and go back to doing the work by hand. The page's verdict is "It isn't you." The cause it gives is missing context. The work that matters lives in your files, your donor records and your colleagues' heads, and Claude can't see any of it yet.